# Questions about quieter and louder reviews in Claude Code

**My `/code-review` report listed no style-level issues or old bugs. Why?**
With Fable models and Claude Opus 5.5 or later, any effort level under `max` leaves two severities out by default: nits, which are minor issues such as code that breaks a `CLAUDE.md` rule, and pre-existing bugs, which were in the codebase before your change and are left as they were.

**Does that happen on every surface?**
It applies in the terminal. `claude -p` and the Agent SDK follow it from Claude Code v2.1.347. The VS Code extension, the desktop app and cloud sessions follow it from v2.1.348.

**How do I see the hidden findings?**
On v2.1.339 or later, add the flag for the kind you want. `/code-review --include-nits` shows nits, `/code-review --include-pre-existing` shows older bugs, and the two flags can be passed together.

**A nit showed up although I passed neither flag. Is that a mistake?**
No. A nit or pre-existing bug stays in the report when Claude marks it as a security problem or as a violation of your `REVIEW.md` review rules. In a `claude -p` run with text or JSON output you can recognize these in the reply text by their `category`, which is `security` or `review-md`.

**Can I keep reviews from starting unless I type the command?**
Yes. Put a `skillOverrides` entry in a settings file, for example `~/.claude/settings.json`:

```json
{
  "skillOverrides": {
    "code-review": "user-invocable-only"
  }
}
```

Neither Claude nor a scheduled task can start the review after that, and `/code-review` remains available at the prompt.